**Q: Reviewing a teammate's pull request: their AWS KMS key policy for Anthropic CMEK lists workspaces as bare UUIDs. Shouldn't those values begin with `wrkspc_`?**

A UUID is the right form here. When an AWS KMS key policy for customer-managed encryption keys (CMEK) names workspaces, it uses their compartment IDs. A compartment ID is the UUID that Anthropic gives each workspace for encryption.

The identifier you're thinking of, the one that starts with `wrkspc_`, is the workspace ID, which is a different value. In the review, confirm that each UUID is the compartment ID of the intended workspace, and flag any `wrkspc_` value that appears in its place.